**My manager asked whether our Cyber Verification Program ticket can be closed now that verification passed for our cloud account. I think so?**

Keep it open for one more step. For the Cyber Verification Program, linking an AWS account or a Google Cloud project in Anthropic's Verification Portal isn't the end of the setup. You still have to turn on program access for the linked account.

A **Linked** status on the account's page confirms that the link worked, and turning on program access is a separate action that follows it. The Linked cloud accounts page at https://platform.claude.com/docs/en/manage-claude/linked-cloud-accounts covers how to turn it on.